According to the spec sheet that an elevator-maintenance firm's IT group sent over, calls to the model proxy must carry `X-Proxy-Auth: Token <key>`. The developer of the service-ticket agents changed the header name, and the proxy now receives the bare key with no word in front of it.

That is the expected behavior on a self-hosted Claude Managed Agents server with `inference.provider: gateway`. Out of the box, the gateway credential travels in the `Authorization` header after the word `Bearer`. Once `inference.credentials.send_as.header` (`CMA_INFERENCE__CREDENTIALS__SEND_AS__HEADER`) names any other header, the default becomes no scheme, meaning no word precedes the credential. To add one, set `inference.credentials.send_as.scheme` (`CMA_INFERENCE__CREDENTIALS__SEND_AS__SCHEME`):

```yaml
inference:
  credentials:
    send_as:
      header: X-Proxy-Auth
      scheme: Token
```

A proxy that wants only the key in a custom header needs `header` alone. One that accepts `Authorization: Bearer` needs neither setting.